Aisha maintains the how-to write-ups that employees at her engineering company consult. One guide on printer setup is out of date, another on the new VPN doesn't exist yet, and she first has to find what has already been written and how it is grouped.

The Freshservice plugin for Claude includes tools for solution articles and the categories that organize them. Its Claude marketplace listing names six:

- `fetchSolutionCategories` and `fetchSolutionCategory` for categories
- `fetchSolutionArticles` and `fetchSolutionArticleSearch` for retrieving and searching articles
- `createSolutionArticle` for a new article
- `updateSolutionArticle` for changing an existing one

For Aisha, the search and fetch tools match finding the printer guide, `updateSolutionArticle` matches revising it, and `createSolutionArticle` matches writing the VPN piece. The two category tools in the list are both fetch tools.